**"Not tried: above your cost limit"**

This label appears in the options table of a Claude API latency search beside a paid option that was priced but never run. The option earns a test when the per-task cost limit has room for it, when the user wants to know what it delivers, or when an offsetting saving such as a smaller model might bring total cost per task inside the limit. With no promising pairing, the label applies. The option is fast mode, which otherwise serves as a fourth axis alongside model, effort and thinking.